Four and nine participants are the two thresholds in the Zoom plugin's example strategy for choosing video quality in the Zoom Video SDK for Web. Small meetings of 4 or fewer use `Video_360P`, medium meetings of up to 9 use `Video_180P`, and larger meetings drop to `Video_90P` thumbnails. A spotlighted or active speaker is checked first and receives `Video_720P`. The logic lives in `getQualityForLayout(totalParticipants, isSpotlight = false)`.

```javascript
const quality = getQualityForLayout(participants.length);
```